The **Relaunch Claude Desktop** card appears in the sidebar of an open Claude Desktop when a changed Claude apps gateway policy includes settings that need a restart, such as `skillCreationEnabled`. Until the user restarts the app, the previous configuration stays in effect. After 24 hours by default, Claude Desktop shows a restart dialog, and it restarts on its own after 2 minutes of inactivity.